**`AUTHORIZED_APPROVERS`**

`AUTHORIZED_APPROVERS` is a GitHub repository variable in Anthropic's Long-Horizon Coding Agent demo, the archived AWS re:Invent 2025 system that builds full-stack applications from GitHub issues. Its value is a comma-separated list of GitHub usernames for rocket-reaction approval, meaning approval of an issue by adding a 🚀 reaction to it. The deployment checklist in LEARNINGS.md lists it among the variables to set during GitHub repository setup for a new fork.